A setup link is one of two ways for a Claude Tag admin to get a service connected when someone else administers that service: the admin sends the link to that person. The other way is a written request, which can open like this:

```text
Please create a service account in [service] for our Claude agent, scoped to [read-only / the specific project], and send me the credential through [your secrets channel].
```